A person who follows a support link from Claude may wonder whether the responder on the other end has read their chat. The responder has not, and the account details stay unknown to them as well, because Anthropic does not pass conversations along. The same holds for the safety plan tool: Koko, its provider, cannot see Claude conversations or accounts, just as the crisis helplines cannot.